**How to Fix the First Lines of an Outreach Email with the Slop Test**

The Slop Test is a reference file that the outreach-composer skill in Anthropic's small-business plugin gives Claude for checking sales drafts written on behalf of a business owner. These steps apply its rules to the opening of a message.

**Step 1: Delete any opening compliment.** Praise for the prospect's business is removed. The file names "I've been following your work and I'm impressed by what you're building" as the single most recognizable opener in cold email, and reasons that a line everyone uses signals a mass send.

**Step 2: Remove any banned opener.** Eight of them read as generated whatever follows:

- "I hope this email finds you well"
- "I hope you're doing well"
- "I wanted to reach out"
- "I came across your company and"
- "I've been following your work"
- "Quick question for you"
- "I'll keep this brief"
- "I know you're busy, so"

**Step 3: Start with the specific reason for writing.** A permit filing, a mutual customer or the thing that happened all qualify. The file's sample good opener reads:

```
Saw you filed for the Kellogg Street building. Congratulations.
```

**Step 4: If the draft runs long, cut.** A message over its word ceiling is cut rather than tightened, and the opener is among the first parts to go, along with the credentials paragraph and the closing summary. The file says none of the three earns its space.

The file's worked rewrite, which uses made-up people and companies, applies these steps. A cold email that fails every check ends at less than half its length, with a real fact as the opener, a specific claim about comparable customers in place of credentials, an answerable ask, no banned phrases, and the owner's own greeting, sign-off, characteristic phrase and sentence length.